**Getting the dependencies for the Browser Use Demo tests**

A developer who wants to check Anthropic's Playwright-based browser automation demo for Claude first needs its test dependencies. One route reads them from a requirements file:

```bash
pip install -r test-requirements.txt
```

The alternative route installs with extras:

```bash
pip install -e ".[test]"
```

Either command prepares the pytest suite found under `browser-use-demo/tests/`, which belongs to the Browser Use Demo in the claude-quickstarts repository on GitHub.